**Empty slices in preserved-thinking measurement**

An empty slice is a sample of Claude API traffic in which no `thinking` block is sent back, so the check on replayed blocks has no input. Three sources produce one: the first request of any conversation, which replays nothing; short turns, which may return no thinking block; and a harness that strips thinking before resending history. On every run, read the number of replayed thinking blocks before interpreting the number dropped.